**Questions and answers: reading the numbers in the pdf skill's examples**

These answers concern code in REFERENCE.md, the advanced reference of the pdf skill in Anthropic's anthropics/skills repository.

*What do the number pairs in a reportlab `TableStyle` entry mean?*
They are the start and end cells of the range being styled. A table takes its style through `table.setStyle(TableStyle([...]))`, and each tuple lists a command, the two cells and then values. In the sample sales table, `(0, 0), (-1, 0)` is the header row, `(0, 1), (-1, -1)` is the body, and `(0, 0), (-1, -1)` is every cell.

*Which settings does that table use?*
The header has `FONTSIZE` 14, `BOTTOMPADDING` 12, `FONTNAME` `'Helvetica-Bold'`, `BACKGROUND` `colors.grey` and `TEXTCOLOR` `colors.whitesmoke`. Body rows have `BACKGROUND` `colors.beige`. All cells get `ALIGN` `'CENTER'` and the entry below, with `colors` imported from `reportlab.lib`:

```python
('GRID', (0, 0), (-1, -1), 1, colors.black)
```

*What unit does a pypdf crop use?*
Points. The example sets `page.mediabox.left` and `page.mediabox.bottom` to 50, `page.mediabox.right` to 550 and `page.mediabox.top` to 750. It then passes the page to a `PdfWriter` with `add_page` and writes `cropped.pdf`.

*What are 3.0 and 255 doing in the figure-detection sketch?*

```python
bitmap = page.render(scale=3.0)
img = bitmap.to_pil()
img_array = np.array(img)
mask = np.any(img_array != [255, 255, 255], axis=2)
```

The scale of 3.0 makes pypdfium2 render a high-resolution page, and the comparison with `[255, 255, 255]` marks non-white regions. The reference calls this simplified and says real use needs more sophisticated detection. Contours, bounding boxes and saving the figures are not implemented.